A delivery fleet's maintenance planner got a reply that stopped right after Claude asked the stronger model for input. The developer wonders what to send next: a prompt, or a made-up tool answer?

Neither is needed. The planner uses Claude's advisor tool (beta), where an executor model consults an advisor model. A response with `stop_reason: "pause_turn"` can hold the advisor's `server_tool_use` block with no result yet. Append that assistant message unchanged and resend it with the same tool and header. In Python:

```python
messages.append({"role": "assistant", "content": response.content})

response = client.beta.messages.create(
    model="claude-sonnet-5",
    max_tokens=16000,
    betas=["advisor-tool-2026-03-01"],
    tools=[{"type": "advisor_20260301", "name": "advisor", "model": "claude-opus-5-6"}],
    messages=messages,
)
```

Omitting the advisor tool here returns a 400 `invalid_request_error`, since the pending block has no tool definition to run against. Requests that enable Resumable Messages (beta) continue with the resumption token instead.